Claude Sonnet 4.6 is the model Morgan Stanley used when it worked with Anthropic to develop an AI agent for its finance staff. Development took under five months, according to Anthropic's article of December 18, 2026. The agent helps controllers, the finance staff who trace information across systems during the monthly close, investigate breaks, meaning differences between financial records that don't match.